**Q: I assume the bar for passing reader testing in doc-coauthoring doesn't change whether sub-agents or I do the testing. Is that so?**

That's correct. Anthropic's doc-coauthoring skill (anthropics/skills repository) gives one exit condition for both approaches to Reader Testing: the sub-agent approach, used where sub-agents are available such as Claude Code, and the manual approach, used where they are not, such as the claude.ai web interface. The document is ready when Reader Claude, the fresh instance with no context from the authoring conversation, consistently answers questions correctly and doesn't surface new gaps or ambiguities. In either approach, problems found along the way send the affected sections back to refinement.